Screening results are in for a hotel-review summarizer on the Claude API, and the developer is tempted to keep the three fastest setups and delete the rest. In a measured latency search, the quick first pass over a subset of the eval's scored tasks drops only clear losers. A configuration (model, effort level and thinking setting) loses clearly in one of two ways. Either it lands under the quality bar by more than the margin written down beforehand, for example the quality noise plus a few points. Or it is slower than another configuration by more than the noise, with no better quality and no lower cost. Noise is the gap between two side-by-side runs of the current setup. A slower setup that is cheaper or scores higher is therefore not dropped for its speed.